**How to build and run a test suite with the Anthropic Console's Evaluate feature**

The Evaluate feature, which Anthropic announced on July 9, 2024, lets a developer test a prompt against a range of real-world inputs inside the Anthropic Console, with no need to manage tests by hand across spreadsheets or code. Anthropic says that testing of this kind can help build confidence in a prompt's quality before it is deployed to production. A test suite here means the collection of test cases, or sample inputs, that the prompt is run against.

1. **Collect test cases.** Add them manually, import them from a CSV, or have Claude auto-generate them with the "Generate Test Case" feature.
2. **Steer the generation.** A prompt's variables are the inputs that each test case fills in. For each variable, view Claude's understanding of the generation requirements and adjust it. This gives finer-grained control over the test cases Claude produces.
3. **Edit.** Modify any test case as needed.
4. **Run.** One click runs all of the test cases.
5. **Revise.** Create a new version of the prompt and re-run the test suite, which makes iteration quick.
6. **Compare.** Put the outputs of two or more prompts side by side to see how they differ.

Steps 5 and 6 can be repeated for each further version of the prompt.